How long will it take, and is anything outstanding? An applicant who submitted from a vendor's link finds both answers on the application's page in Anthropic's Verification Portal, which gives the expected timing and flags items to answer or retry. The outcome itself arrives in an email from Anthropic. Meeting the program requirements can be slow, so the waiting period is the time to work on them for any company that intends to turn on Enterprise Frontier Safeguards (EFS), which is in beta.